A software architect at a concert venue group worries about two customers buying the last seat at the same moment. She has no crash or error message to chase, only a design question.

Anthropic's article "Fix software bugs faster with Claude," published October 28, 2025, notes that some bugs require structured reasoning rather than direct debugging. In its guidance on Claude Code, Anthropic's command line tool for agentic coding, it suggests prompts such as:

- "Think through concurrency issues if two users trigger checkout simultaneously"
- "What breaks if we shorten token expiry from 24 hours to 15 minutes?"
- "Help me reason through a safe refactor for our session handler"

The first prompt fits her worry directly. According to the article, Claude breaks such problems down systematically, identifies race conditions and suggests mitigation strategies.